Finding out what a caller said, locating one detail in a call transcript, and catching up on the week's follow-ups are all things a user can ask Claude to do, according to a plugin listing in the Claude marketplace. That listing also credits the plugin's assistant with spam screening and message taking. The assistant in question is the Popcorn Assistant, and the plugin is Popcorn, which connects a phone number to Claude.